A DevOps engineer lost her note of the token that her team's Claude Code sessions use to reach an approved ticketing service. She hopes to read it back out of the organization's activity history.

That will not work. The token is stored as a Claude Code agent proxy credential. Credentials hold the secrets the agent proxy injects into requests that Claude Code sessions send to approved external services, and each one belongs to an agent proxy profile, a reusable bundle of access policy. Audit events in the Compliance API feed, `GET /v1/compliance/activities`, such as `ccr_agent_proxy_credential_created`, carry only credential names and settings, never the secret material. A `ccr_agent_proxy_credential_deleted` event means the credential's secret material was removed and can no longer be sent to any host.